Running the Claude apps gateway under Node doesn't work: the process exits while booting, because the gateway has to run from the native binary. An operator who hits this should install Claude Code through one of the standalone install methods and start the gateway again. The boot output that identifies this cause contains the text `requires the native binary`.